**Q: Can I pick the directory a mounted repo shows up in? Managed Agents, Go.**

You can, with `MountPath`. In Claude Managed Agents, a GitHub repository is mounted into a session as a resource, which the Go SDK describes with `anthropic.BetaManagedAgentsGitHubRepositoryResourceParams`:

```go
repo := anthropic.BetaSessionNewParamsResourceUnion{
    OfGitHubRepository: &anthropic.BetaManagedAgentsGitHubRepositoryResourceParams{
        URL:                "https://github.com/org/repo",
        MountPath:          anthropic.String("/workspace/repo"),
        AuthorizationToken: "ghp_your_github_token",
    },
}
```

With this value the repository appears at `/workspace/repo`. Watch the types: the path goes through `anthropic.String(...)`, while `URL` and `AuthorizationToken` are bare strings. Put the value in the `Resources` slice of `anthropic.BetaSessionNewParams` when you call the beta method `client.Beta.Sessions.New`.